**Q: Can't I just summarize the dialogue in a QuickDesign video prompt, like "she's speaking enthusiastically about the product", and let the model fill in the words?**

No, not if you want your script spoken. According to the QuickDesign skill (from the quickdesign plugin in anthropics/claude-plugins-community), Seedance, Kling and Veo3 with native audio generate dialogue audio that matches the quoted speech in the prompt. The quotation is what the audio follows. If the script is paraphrased into a description such as "speaking enthusiastically", the skill says the result is ambient sounds or wrong content. For that reason it instructs Claude not to strip or paraphrase a script the user supplied, and to keep the exact words in quotation marks.